# Post-incident review: three `view` defects in a custom memory handler

**Context.** A research assistant on `claude-opus-5-6` uses the memory tool, through which Claude requests operations on files under `/memories` and the application carries them out. The team swapped the Python SDK's `BetaLocalFilesystemMemoryTool` for its own handler, and three defects surfaced.

**Defect 1: new users got an error.** The handler reported `/memories` as missing when a user had saved nothing. A first `view` of an empty store is not an error. The class the team had replaced, which ships in both the Python and TypeScript SDKs, creates the memory root before Claude's first call and returns the directory-list header plus a single size-and-path line for the empty directory. The fix copies that behavior.

**Defect 2: open-ended ranges came back wrong.** This call exposed it:

```json
{
  "command": "view",
  "path": "/memories/findings.txt",
  "view_range": [200, -1]
}
```

`view_range` is an optional `[start_line, end_line]` pair for text files, so `[1, 10]` means lines 1 through 10. An end value of `-1` means everything to the end of the file, and the handler had dropped the last line. Ranged calls deserve tests, because Claude's tool description says the text view is truncated for files longer than 16,000 characters, which makes follow-up ranged views expected traffic.

**Defect 3: an image path crashed the handler.** It opened `/memories/chart.png` as text. The tool description says `view` displays `.jpg`, `.jpeg`, and `.png` files, so such paths need their own branch.

**Added during review.** Files with more than 999,999 lines now return `File {path} exceeds maximum line limit of 999,999 lines.`